To limit what Claude Code as a whole can reach, the right tool is a container or a virtual machine with Claude Code running inside it. The sandbox that confines Claude's shell commands doesn't serve that purpose, because a party who controls the commands Claude runs, for instance through a malicious repository, can bypass it. Such a party could have Claude run a command a second time, outside the sandbox. For this reason, Claude Code's Bash sandboxing should not be treated as a security boundary.